Before approving an experiment, a startup's finance lead asks a plain question: if we pay up front to digest our documents, how many questions does it take to earn that money back?

For the knowledge-wiki quickstart in anthropics/claude-quickstarts, which reads a corpus once into a markdown wiki on Claude Managed Agents, the README gives numbers. Building the wiki once cost about $19 on the benchmark's average, and the run recorded in the notebook cost about $16. On the benchmark's figures, the wiki pays for itself after about 240 questions, measured against a larger model that searches the raw documents with no wiki. The saving comes from a small model answering from the wiki at about 1/15 of the price per answer.

A different run will vary with model, corpus and current pricing, and the notebook measures these costs on the team's own run.